The `is not False` comparison on `fallback_has_prefill_claim` is deliberate in Python recovery code for fallback credit (Claude Platform beta, `fallback-credit-2026-07-01`). This flag, found in a refusal's `stop_details`, governs the continuation attempt, the retry that asks another model to carry on from the partial response. Only an explicit `false` should skip that attempt. Some cloud platforms can omit the flag, and a truthiness test would wrongly treat the omission as a no.

```python
details = response.stop_details
if details.fallback_has_prefill_claim is not False:
    ...  # queue the continuation attempt with the token
```